Each morning at nine, Imke, who coordinates volunteers for a food bank, opens Slack and types the same request: summarize what happened in the logistics channel yesterday. She has a sticky note on her monitor so that she doesn't forget, and on her days off nobody asks at all.

What she needs is a routine in Claude Tag, the second generation of the Claude app in Slack. A routine is a task that Claude runs on its own, either on a schedule or a single time. A daily digest like Imke's is one typical example, and a channel watch is another. She asks Claude in the channel to set up the morning summary as a routine, and the sticky note can go. When she wants a task done just once without being there to prompt it, a run-once routine covers that case too.